**Six posts, with every skip explained**

Six posts across a week that included a live incident is the total for an invented web shop's checkout status routine, and the cycles that stayed silent can still be checked afterward. Skips carry reasons such as "channel picture current". Three judgments (holding an improvement until confirmed, flooring the health label when data is missing, and discounting backlog from an old spike) are each flagged in the stored report. This low-noise, auditable behavior is illustrated by `weather-week.md`, a fictional example in Anthropic's anthropics/oncall-kit repository.